# Troubleshooting: Claude Tag can't call an API behind your authorization server

These entries cover a Claude Tag authorization server connection, in which an identity token is traded for an access token from an OAuth 2.0 server you run.

**The test was sent in a direct message.**
Claude reports HTTP 403 with a reason starting `request blocked: federated connections work only in agent sessions`. A direct message with `@Claude` is a personal session, and federated connections don't work there. Repeat the request from a new thread in a Slack channel where the connection applies.

**An older thread doesn't use the connection.**
New threads get the connection automatically, while a running thread may need a prompt. Tell Claude to use the API and give its host name. If it still can't, send `@Claude !restart` in that thread to move it to a fresh session with your organization's current configuration.

**Someone asks Claude to fetch the token by hand.**
Claude has no way to do that. The exchange runs in Agent Proxy, outside Claude's sandbox.

**The request fails and Claude gives no cause.**
If your server refused the JWT bearer grant, only your server has the reason. From Claude's side, the request simply failed, so check the error on the authorization server.

**A path was entered as `/*`.**
In these path lists, `*` matches only a literal `*`. Open the connection's **Edit connection** dialog and look under **Path prefixes** first. If `/*` is there, delete it and save. The entry may instead be in **Allowed API paths**, a list the console doesn't show. Changing that list requires collecting the server's values, removing the server and connecting it again.